**How to prepare a cURL request for the Claude Tag API**

These steps set up raw HTTP calls to the Claude Tag API, the beta API with which Claude Enterprise organizations manage Claude Tag in Slack.

**1. Get the key from the right person.** Ask your organization's primary owner for an Enterprise Admin API key. They make it on the API settings page in claude.ai, at **Organization settings > API** (https://claude.ai/admin-settings/api-access). Don't reuse a key from the Claude Console, because it won't work. The key has to belong to the Claude Enterprise organization as a whole. Store it in `ANTHROPIC_API_KEY`.

**2. Define the three headers that go on every call.** This Bash array can be passed to `curl` as `"${HEADERS[@]}"`:

```bash
HEADERS=(
  -H "x-api-key: $ANTHROPIC_API_KEY"
  -H "anthropic-version: 2026-10-21"
  -H "anthropic-beta: experimental-claude-tag-2026-10-21"
)
```

**3. Add a fourth header when you send JSON.** A request with a JSON body also needs the content type:

```bash
JSON_HEADERS=("${HEADERS[@]}" -H "content-type: application/json")
```

**4. Leave out organization and workspace selectors.** The key decides which organization a call affects, and no request names an organization. Sending `anthropic-workspace-id` has no effect: the API ignores that header, since nothing in Claude Tag sits inside a Claude Platform workspace.

**5. Check the beta header first when a call fails.** If `anthropic-beta: experimental-claude-tag-2026-10-21` is absent, the answer is `404` for every request, exactly as though there were no such endpoint. A correct URL and a valid key don't change that outcome, so a script that sees `404` on all of its calls should be inspected for this header before anything else.